Green and red arrows fill nearly every cell of the results page for a birdwatching log app, whose Claude API feature turns field notes into species entries. The club volunteer who approves releases asks which of the eight prompt edits mattered, and the page gives no hint, since a half-point shift looks as loud as a ten-point one.

A `/claude-api hillclimb` report, written when the run-eval, read-failures, change-and-rerun loop ends, treats emphasis as scarce. Its per-round table lists each round's change, train score, test score and guardrail columns, but it flags only the deltas that clear noise. Deltas within noise are greyed out or suppressed. The reader's eye then lands on the rounds where something actually moved, and random variation between runs does not compete for attention.